**Long contracts, short deadlines. Any Claude guide for condensing them?**

*Building an internal tool. Researchers need the important points without reading every page first.*

Look at the legal summarization guide in the Claude Platform use-case guides. It shows how to summarize legal documents with Claude, with two aims: extracting key information and expediting research. Your tool needs both, since the researchers want the important points pulled out and want to reach them faster.

Legal summarization is one of five common use cases that have an in-depth production guide. The remaining four are ticket routing, customer support agents, content moderation, and commerce agents, and none of those targets legal documents, so this is the one to open.